**Getting the call order right in a web Zoom Video SDK app**

A media stream should be requested only once the session has been joined, so the order of calls matters. Before the join come `ZoomVideo.createClient()` and `client.init()`. After `client.join()` resolves, the app calls `client.getMediaStream()`, registers its event listeners and looks up its own user with `client.getCurrentUserInfo()`. This six-step sequence is the Session Join Pattern, an example in the partner-built Zoom plugin for Claude in Anthropic's knowledge-work-plugins repository.

```javascript
await client.join(topic, signature, userName, password);

// Step 4: Get stream (ONLY AFTER JOIN!)
stream = client.getMediaStream();
```